On Claude Platform, "context awareness" names a model's ability to track how much of its context window remains during a conversation. That remaining space is also called the model's "token budget," and a context-aware model manages its tasks against it. Exactly two models have the capability: Claude Haiku 4.5 and Claude Sonnet 4.5. Claude Sonnet 4.5 is retired on Anthropic-operated platforms, while partner-operated platforms follow retirement schedules of their own.